**Writing a paper that cites Anthropic's safety testing of Claude Opus 5. Which document do I reference?**

*I've searched platform.claude.com and mostly found token limits and prices.*

Cite the Claude Opus 5 system card. It records the safety evaluations run on the model and the deployment decisions made for it, which is the material you're after. The card is hosted on anthropic.com, outside the developer documentation domain you were searching, at https://www.anthropic.com/claude-opus-5-system-card. Keep the version in your citation: this card is about Claude Opus 5, released July 24, 2026, which is now a legacy model. Claude Opus 5.6 is the current Opus model.